**Q: Tool names in the `web_fetch` URL filters of `anthropic_beta_agents`: does capitalization matter?**

It does. In the Anthropic Terraform provider's `anthropic_beta_agents` data source, `client_tool_results` says which custom tools' results contribute URLs that `web_fetch` may fetch, and it sits under `items.tools.agent_toolset_20260401.configs.web_fetch.url_sources`. Each entry in its `except.tools` list (tools whose results do not contribute) and its `only.tools` list (tools whose results do contribute) has a read-only string called `name`, which is the name of the tool. That name is compared exactly, so upper and lower case letters are treated as different. An entry whose capitalization differs from a tool's name does not match that tool.